After an acquisition, a recruiting platform has teams on AWS, Google Cloud and Microsoft's cloud. All of them want job descriptions to appear word by word as Claude writes, and an architect must confirm that no team or model is left out.

Messages API streaming works on every Claude model. It is available on:

- the Claude API
- Amazon Bedrock
- Claude Platform on AWS
- Claude Models on Google Cloud, both Anthropic managed and Google managed
- Microsoft Foundry
- Amazon Bedrock's `bedrock-runtime` endpoint

Streaming is switched on by setting `"stream": true` when creating a Message, which delivers the response incrementally as server-sent events (SSE). The last entry carries a caveat: `bedrock-runtime` supports streaming for all models but does not stream plain server-sent events. An AWS team using that endpoint should not expect client code written for raw SSE to match what it receives.